`kubectl get --raw` reads both values that a Kubernetes federation issuer needs for Workload Identity Federation (WIF) on Claude Platform.

```bash
kubectl get --raw /.well-known/openid-configuration | jq -r .issuer
kubectl get --raw /openid/v1/jwks
```

The first command prints the cluster's issuer URL. The second, run from inside the cluster, returns the signing keys used for `inline` mode. Register only the contents of the returned `keys` array and leave out the surrounding `{"keys": [...]}` wrapper.